**Finding what changed in a Claude Code version**

To learn what a particular Claude Code version introduced, you can read its release notes within the session. The notes are available for each version and can be both browsed and searched. On Claude Code v2.1.345 or later, the command that opens them is `/changelog`, and typing its alias `/release-notes` leads to the same place.